**Study notes: AI-native software, who benefits, and what it looks like**

**1. A second interface.** Anthropic observes that traditional software is built for humans who use web interfaces. The Model Context Protocol (MCP), an open standard for connecting large language models to external systems, adds a parallel interface designed for AI interaction. Anthropic says this lets applications become AI-native and makes integrations more reliable. It also describes MCP as a foundational protocol for agents, because wider adoption by applications makes it increasingly practical for AI agents to handle complex, multi-step workflows independently.

**2. Three audiences.** Anthropic names a benefit for each group:
- Developers get a standardized way to build an integration once and have it work with any compatible AI.
- Enterprises gain secure, IT-controlled AI connectivity that scales across their organization.
- Consumers can connect their favorite tools to AI instantly and need no technical knowledge to do so.

**3. Examples in Claude.** Connectors are the MCP-powered integrations available in Claude.
- The Canva Connector lets Claude generate new designs directly within Canva.
- The Notion and Linear Connectors work together: Claude can access pages in Notion and use them to update tickets in Linear, which turns unstructured context into organized tickets.
- The Figma Connector gives Claude access to designs within Figma. Claude Code can then create working prototypes of websites, applications or user interfaces from designs created in Figma.